A data analyst called Mei put off trying Claude Code because she believed she first had to set up Node.js and a command-line tool. After installing the Claude desktop app, she also typed `claude` in her terminal and found that nothing ran, which made her suspect a broken install.

Nothing is broken. The Claude desktop app ships with Claude Code inside it, so its **Code** tab works without Node.js and without the CLI (the command-line version of Claude Code). Mei can open the Code tab and start a session immediately, provided she has a Pro, Max, Ultra, Team, or Enterprise subscription. The `claude` command in a terminal is a different matter: to have it, she must install the CLI separately.